**Legacy SDK entrypoint removed in Claude Code 2.0.25**

The legacy SDK entrypoint of Claude Code was removed in version 2.0.25. The release note asked users to migrate to another package for future SDK updates:

```
@anthropic-ai/claude-agent-sdk
```

It also linked a migration guide at https://platform.claude.com/docs/en/agent-sdk/migration-guide. Earlier, version 2.0.0 had announced that the Claude Code SDK was now the Claude Agent SDK.